A marketing technologist named his team's catalog `Growth Tools` and one of its plugins `_seo helper`, because those looked friendly. The Claude Code validator now refuses both names.

Claude Code identifies a plugin by an id of the form `plugin@marketplace`. Each half may contain only the letters a-z and A-Z, digits, `.`, `_` and `-`, and it must begin with a letter or digit. Spaces break the rule, and so does a leading underscore. `claude plugin validate` reports an error for either half. For the marketplace, the message begins `Claude Code cannot install plugins from marketplace "<name>"` and asks him to change the marketplace's `name`. For an entry, it begins `Claude Code cannot install plugin "<name>"` and asks him to change that entry's `name`. Renaming them `growth-tools` and `seo-helper` satisfies the rule.